Going from single-page applications to multi-page, full-stack apps that integrate many libraries takes a baseline level of quality, Marcus Lowe said in an Anthropic customer case study, and he credited Claude with helping his company reach it. The result was multi-platform applications with backends, mobile apps, product paywalls, and API and AI integrations. Reliability at scale, in Lowe's account, freed the team to work on the agent and the full user job instead of merely keeping the AI functioning. Lowe is co-founder of the app-building startup Anything.